The memory tool adds an automatic first step to tasks on the Claude API. When it is enabled, a Claude 4 or later model checks its memory directory before starting the work. The check arrives at the application as a `tool_use` block, Claude's request to run a tool, and in a typical interaction it looks like this:

```json
{
  "type": "tool_use",
  "id": "toolu_01C4D5E6F7G8H9I0J1K2L3M4",
  "name": "memory",
  "input": {
    "command": "view",
    "path": "/memories"
  }
}
```

The application then replies with the directory contents.